**If our CCU balance hits zero overnight, will Claude in Microsoft Foundry stop answering until someone tops it up?**

There's no balance that could reach zero. Claude Consumption Units (CCUs) are the unit in which Claude usage on Microsoft Foundry is measured and billed, but they don't work like prepaid credits. You never load them in advance, nothing counts down as you make requests, and you aren't signing up for a committed quantity. Instead, usage is metered hourly in CCUs and charged afterward on your monthly Azure invoice through the Azure Marketplace. A top-up alert or a script that watches remaining CCUs would have nothing to read.